**Getting the text of a compaction summary**

The summary that Claude Code writes when it compacts a conversation can be read by a hook, for instance to log it. That text is delivered in the `compact_summary` field, next to a `trigger` field and the common input fields such as `session_id` and `cwd`. Register the hook on the PostCompact event to receive it. The event-specific part of the JSON input has this shape:

```json
{
  "trigger": "manual",
  "compact_summary": "Summary of the compacted conversation..."
}
```